# Forum answer: "My variable disappeared between requests"

> I'm calling `claude-opus-5-6` with the code execution tool on the Claude API, type `code_execution_20250825`. In request one, Claude loaded my data into a variable called `df`. In request two it had to start over. What am I missing?

Two separate things are going on.

**First, check which container the second request used.** The container is the sandbox where Claude's commands run. A request lands in a new one unless it passes back the container ID from an earlier response. Look at the top level of your first response for the `container` object and keep its `id`.

**Second, container reuse alone won't keep `df` alive on your tool version.** Python is pre-installed, and Claude normally uses it in two moves: the file operations sub-tool writes the code, and a Bash command runs it. Version `code_execution_20250825` supports those Bash and file operations but has no REPL state persistence.

Interpreter state, such as variable bindings, carries across requests only when all three of these hold:

- The tool version is `code_execution_20260120` or later.
- Programmatic tool calling is in use, meaning that code in the sandbox can call your request's other tools.
- The later requests reuse the same container.

The changed tool entry looks like this in Python:

```python
tools=[{"type": "code_execution_20260120", "name": "code_execution"}]
```

No beta header is required. Watch the model, though: Claude Haiku 4.5 accepts the newer tool types, but programmatic tool calling and state persistence aren't available on it, so they behave like `code_execution_20250825` there.

One last warning for your setup: a reused container still has no internet access. Claude can't download a package in either request and is limited to the pre-installed libraries.